**Q: Is the CDN the only way to put the Zoom Cobrowse SDK on the customer's side? That's my understanding, and I'd prefer npm.**

The CDN is not the only route. The examples in the zoom-cobrowse-sdk skill, part of the Zoom plugin in anthropics/knowledge-work-plugins, cover customer-side integration by either CDN or npm, in `examples/customer-integration.md`. The agent side has two options as well: `examples/agent-integration.md` covers both iframe and npm setup patterns. One condition applies to your preference. The skill says npm integration requires BYOP (Bring Your Own PIN) mode, and it suggests npm for a custom agent UI with full control. The CDN method suits most use cases, uses a Zoom-hosted iframe for the agent, and has an automatic PIN without BYOP.